**Where the student stands: Part 1 of the law-student cold-start interview**

The law-student plugin in Anthropic's claude-for-legal GitHub repository begins with a setup skill, `/law-student:cold-start-interview`. The skill interviews the user and writes a practice profile, a configuration file that the plugin's other skills draw on. Part 1 of the interview, titled "Where you are," is budgeted at about one minute and collects four things.

The first is the student's year: 1L, 2L, 3L or LLM. The second is school type, given as T1, T2, T3 or T4. That answer calibrates difficulty in the drill and exam-forecast skills that run later, and the name of the school isn't needed. The third is the current semester's classes, each recorded with its name, its exam format and how far the student has reached in the syllabus. The fourth, if the student knows it, is the bar jurisdiction and target date.

Each answer has a destination. Part 1 feeds `/law-student:study-plan` and `/law-student:outline-builder`, and the classes listed become scheduled study blocks. The exam format recorded for each class determines what `/law-student:exam-forecast` and `/law-student:irac-practice` prepare the student for.

The bar information goes to `/law-student:bar-prep-questions`. That skill works backward from the exam date when it schedules MBE question sets and essay practice, and it filters the essay practice to the subjects that the student's jurisdiction tests in essays.